An escape-room puzzle generator on `claude-opus-5-6` opens a ticket for an engineer each time a post-refusal retry earns no credit. Most tickets are closed with "couldn't find anything to fix," and the team wants a filter.

The filter can read `reason` in `usage.fallback_credit`, the outcome object of the fallback credit beta on Claude Platform (`fallback-credit-2026-07-01`). Three values are dead ends for that retry:

- `expired`: the 5 minutes since the refusal have passed, or a single-use token, the kind that a message thread returns, can't be used. Redemption is not possible.
- `reprice_unavailable` and `not_enabled`: the request was served with no credit, and there is nothing to change. These two appear in both `strict` and `best_effort` mode.

Tickets are better spent on reasons that have a fix within the 5 minutes, such as `body_mismatch` or `invalid_target_model`.